Marek is checking tool calls from a browser agent before they run against his company's web-based drawing app. One call asks to keep a key down for 45 seconds, and he wonders whether that is a valid request.

It is not. In the Claude Messages API, the browser toolset's `hold_key` action takes a `BrowserHoldKeyInput` object, and its `duration` field is a number of seconds with a minimum of 0 and a maximum of 30. Alongside it sits `text`, a string naming the key or chord to hold. An optional `tab_id` is the third field; without it the action goes to the active tab. A valid input that holds Tab for five seconds looks like this:

```json
{
  "duration": 5,
  "text": "Tab"
}
```

Marek's validator can reject anything with a `duration` above 30 or below 0.